**`bot:claude` in a condition on `pr/authors`**

In a Claude Approvals condition on `pr/authors`, the fact that holds a pull request's known authors, `bot:claude` can match Claude's apps. On github.com, it can also match commits that a cloud session made and signed.

```yaml
if: "ANY pr/authors = bot:claude"
```

This match comes with a warning for anyone writing `.claude/approvals.yml`. Anyone with write access can have a cloud session commit code of their choice, and that commit can match `bot:claude`. Approvals can't tell whose cloud session made a commit.